**Q: My C# loop crashes with a null reference on Claude's last message, the plain-text answer. What guard belongs at the top of the loop body?**

The final message has no tool call, so your lookup returns null. In the C# SDK's beta tool runner, search the content blocks with `TryPickToolUse`, then check both the stop reason and the result before using it:

```csharp
await foreach (var message in runner)
{
    var toolUseBlock = message
        .Content.Select(block => block.TryPickToolUse(out var toolUse) ? toolUse : null)
        .FirstOrDefault(toolUse => toolUse is not null);

    if (message.StopReason != "tool_use" || toolUseBlock is null)
    {
        continue;
    }

    // toolUseBlock is safe to use here.
}
```

On the `continue` path, call neither `PushMessages()` nor `SetParams()`. With state untouched, the loop exits normally when there is nothing left to run.